**Q: What address do I actually connect to for Zoom WebSocket events, and what goes in the query string?**

The WebSocket connection guide in the Zoom plugin (Anthropic's knowledge-work-plugins repository) gives this URL:

```
wss://ws.zoom.us/ws?subscriptionId={SUBSCRIPTION_ID}&access_token={ACCESS_TOKEN}
```

It takes two parameters. `subscriptionId` is your WebSocket subscription ID from Marketplace. `access_token` is a valid Server-to-Server (S2S) OAuth access token. In the guide's `ZoomWebSocketClient` class, the URL is built from values stored on the client and passed to the WebSocket constructor:

```javascript
const wsUrl = `wss://ws.zoom.us/ws?subscriptionId=${this.subscriptionId}&access_token=${this.accessToken}`;
this.ws = new WebSocket(wsUrl);
```

Note the mixed naming: `subscriptionId` is camel case, while `access_token` uses an underscore.